Before continuing a half-written screenplay outline, a film-production tool wants to know how large the next Claude API request will be. The developer estimates it by counting characters, out of fear that a measuring call would use up the one value that lets the outline continue.

The token counting endpoint is safe for this. It accepts the `resumption` field of Resumable Messages (beta, header `resumption-2026-10-08`), so the counting request can include the resumption token from the paused response:

```json
"resumption": { "type": "enabled", "token": "Er0BCkYIBxgC..." }
```

The returned count includes the incomplete block, the piece of output that was unfinished when the turn paused. After counting, the token stays usable, and the tool sends the same one in the request that resumes the turn. The SDK's automatic resuming doesn't apply to token counting.